**Flashcards: addresses of single-model Claude Sonnet system cards**

A system card is Anthropic's detailed documentation of a Claude model. These flashcards drill five Claude Sonnet versions that each have a card to themselves: 3.7, 4.5, 4.6, 5 and 5.5. Cover the back of each card and recall it.

**Front:** Which of these five URLs places the version ahead of the word "sonnet"?
**Back:** The one for Claude Sonnet 3.7, https://www.anthropic.com/claude-3-7-sonnet-system-card. The addresses for Claude Sonnet 4.5, 4.6, 5 and 5.5 all write "sonnet" first and the version second.

**Front:** What does the Claude Sonnet 3.7 System Card include?
**Back:** It covers Claude Sonnet 3.7 with performance and safety details.

**Front:** Give the two addresses for Claude Sonnet 4.5 and Claude Sonnet 4.6.
**Back:** Version 4.5 is at https://www.anthropic.com/claude-sonnet-4-5-system-card, and version 4.6 is at https://www.anthropic.com/claude-sonnet-4-6-system-card.

**Front:** A colleague sends the Claude Opus 5 System Card when you asked about Claude Sonnet 5. Is it the right document?
**Back:** It is not. The link https://www.anthropic.com/claude-opus-5-system-card documents Claude Opus 5. Claude Sonnet 5 is documented in https://www.anthropic.com/claude-sonnet-5-system-card.

**Front:** Which of the five Sonnet addresses has an extra path segment?
**Back:** Claude Sonnet 5.5, whose card sits under `/document/` at https://www.anthropic.com/document/claude-sonnet-5-5-system-card.

**Front:** Can you get the Claude Opus 5.5 address by swapping "sonnet" for "opus" in the Claude Sonnet 5.5 address?
**Back:** The swap does not produce the listed address. Claude Opus 5.5 has its own system card at https://www.anthropic.com/claude-opus-5-5-system-card, which has no `/document/` segment.